At a plant nursery, Amara trains new staff by showing them a tray she has already counted before handing them a fresh one. She would like to do the same for the app that sends seedling photos to Claude on Amazon Bedrock.

The technique is called one-shot prompting. You give Claude an example image together with its correct analysis, and only then ask it to analyze the target image. In the Claude Academy course "Claude with Amazon Bedrock", an example photo labeled as 11 marbles came before the target photo, and Claude correctly replied "I count 12 marbles in this image".

For Amara, the order is a tray photo she has verified, its correct count, the new tray photo, and her question. Each photo needs its own image part, and the example counts toward the course's stated limit of 20 images per request.